An IT administrator at a shipping company put three employees under a legal hold and set `chatSessionRetentionDays`, `taskSessionRetentionDays`, and `codeSessionRetentionDays` to `3650` for them in Claude Desktop on third-party (3P). A week later, one employee tidied her sidebar and a chat was gone.

Those three keys control the app's automatic deletion of idle sessions. They don't stop deletions by the users themselves. A user whose keys are set this way can still delete her own sessions, for example from the sidebar. She can also open the **Storage** window, which shows Claude's disk use on the device, and delete inactive chats and tasks there. The same window removes the Git worktrees of Code sessions, including uncommitted changes and files that Git ignores. Deletions made in the **Storage** window can't be undone, so the administrator has to account for these user actions separately from the retention keys.